### Session creation needs an agent ID. Where does it come from?

*New to Claude Managed Agents, writing Go. The session parameters have an `Agent` field, but I haven't made anything called an agent. Does the session generate one for me?*

No, a session never creates its agent. In Claude Managed Agents, the agent is a separate object that holds `Model`, `System` and `Tools`, and it has to exist before a session can run. In Go, you create it with `client.Beta.Agents.New()` from the SDK's beta namespace, then point the session at it through `Agent`:

```go
agent, err := client.Beta.Agents.New(ctx, anthropic.BetaAgentNewParams{
    Name:   "Coding Assistant",
    Model:  anthropic.BetaManagedAgentsModelConfigParams{ID: "claude-opus-5-6"},
    System: anthropic.String("You are a helpful coding assistant."),
})
if err != nil {
    panic(err)
}

// In anthropic.BetaSessionNewParams:
// Agent: anthropic.BetaSessionNewParamsAgentUnion{OfString: anthropic.String(agent.ID)}
```

Agents persist, so run that create call during setup and reuse the ID.